# Five limits in an async tools loop, and what each one bounds

Async tools on the Claude Messages API let an application answer a slow tool call with a `"running"` result and deliver the outcome later. They need no beta header of their own. The API measures no timeout, so the time limits are yours to apply. A loop written with the Anthropic Python SDK deals with these five values:

| Limit | Value in Anthropic's example | What it bounds |
| --- | --- | --- |
| `max_wait_seconds` | 600 | The longest single wait |
| `timeout_seconds` | An input of each `wait` call | One particular wait |
| Idle limit | 1800 seconds | Waiting after Claude ends its turn |
| Time limit on the work | Your choice | One slow call |
| `max_retries` | 10 | SDK retries of a failed request |

**`max_wait_seconds`** belongs to the wait tool, which is listed in `tools` beside your custom tools as `{"type": "wait_20261101", "name": "wait", "max_wait_seconds": 600}`. Claude learns the number from the API, but only your code enforces it.

**`timeout_seconds`** can shorten a hold, the period in which you leave a `wait` call unanswered. Take the smallest of your maximum and every integer `timeout_seconds`, and end sooner if a running call finishes. When the response calls any tool besides `wait`, the limit is 0: gather what has finished and move on.

**The idle limit** applies when a response has no tool calls. Store the response, wait for a running call, send its result in a new request, and exit if nothing arrives. Choose a value above your slowest tool's duration.

**The work's own limit** guarantees that every call ends. The work must also halt, child processes included, when the application signals a stop, for example with a `threading.Event`.

**`max_retries`** is set with `anthropic.Anthropic(max_retries=10)`. At the SDK default of 2, a brief API overload could end the loop while a call is running.